**Is it finished enough to ship on?**

Before launching a wine-pairing app for restaurants, a team lead asks whether Claude's reason-before-answering capability is still experimental and whether it ties them to one host.

The feature is thinking, and its status on Claude Platform is stable. It is stable on each of these platforms:

- Claude API
- Amazon Bedrock, and Amazon Bedrock (bedrock-runtime)
- Claude Platform on AWS
- Claude Models on Google Cloud, both Anthropic managed and Google managed
- Microsoft Foundry

The app can launch on one of them and find thinking on the others. Thinking is also eligible for zero data retention (ZDR), with one condition: restrictions apply to Covered Models. Model choice matters separately, since thinking works on supported models such as `claude-sonnet-5-6` and `claude-opus-5-6`.